**Since CLAUDE.md is written for Claude to read, new hires can skip it during their first week, correct?**

Anthropic recommends the opposite. Although Claude pulls a CLAUDE.md file into context automatically when a Claude Code conversation starts, the guide "Scaling agentic coding across your organization" advises including the file in onboarding checklists for people too. Reviewing and understanding the project's CLAUDE.md should be part of the developer onboarding process. The guide's reason is that new team members need to understand two things: the codebase itself, and how Claude Code should be used within the context of that project.